**`inline_agents` in Claude Managed Agents: what's it for, and where does it go?**

It controls whether new agents can be defined on the fly, beyond those you created and listed. The `multiagent_20261001` block carries it in two places, and both default to `{"type": "enabled"}`:

- `workflows.inline_agents` lets a workflow, the multi-agent program your agent writes for a background run, define agents of its own.
- `subagents.inline_agents` lets the agent delegate to agents it defines itself, in addition to those on its roster, `subagents.predefined_agents`.

If you never set either one, both abilities are active wherever `workflows` and `subagents` are enabled. Switching one to `{"type": "disabled"}` requires at least one agent in the neighboring `predefined_agents` list, otherwise the request fails with a 400. The block is a beta feature and is unavailable on Amazon Bedrock.